**Q: I'm on WSL2, and in Claude Code both Chromium and rootless Podman break when Claude runs them with Bash sandboxing on. I figured it's one bug with one switch to flip. Is it?**

They share a cause but not a fix. On Linux and WSL2, programs that create user namespaces, Chromium and rootless Podman among them, can fail inside a sandboxed command. Match the fix to the error:

- `No usable sandbox!` (Chromium): pass `--no-sandbox`, which turns off Chromium's sandbox for web content.
- `cannot clone: Operation not permitted` (Podman): add a narrow pattern such as `podman build *` to `sandbox.excludedCommands`. Matching commands can run unsandboxed with your own access to files and hosts.
- `unshare: unshare failed: Operation not permitted`: look at the `sandbox.allowNestedUserNamespaces` setting, which can let code escape the sandbox.